**Only getting 20 spend limits back. How do I fetch the rest?**

Twenty is the default page size of the Claude API's beta List Spend Limits endpoint, `GET /v1/organizations/spend_limits`. Two optional query parameters control paging. `limit` sets the maximum number of limits per page, from 1 to 1000. `page` takes an opaque cursor copied from the `next_page` field of a previous response.

Each response has a `data` array of spend limits and `next_page`, a string or null. When `next_page` holds a string, pass it unchanged as `page`:

```bash
curl "https://api.anthropic.com/v1/organizations/spend_limits?limit=1000&page=$NEXT_PAGE" \
    -H 'anthropic-version: 2026-10-21' \
    -H 'anthropic-beta: spend-limit-reads-2026-09-26' \
    -H "Authorization: Bearer $ANTHROPIC_API_KEY"
```

Claude Console organizations need early access preview access from their Anthropic account team.